A redacted internal test report, public research or conference talks, or certifications like OSCP, GPEN, or CREST Registered Tester: any one suffices. Add the team's name, lead, approximate headcount, and confirmation of advance authorization for each test from someone with authority over the systems. Security program proof can be a paid bug bounty run for 12 months or more, a current SOC 2 Type II report or ISO/IEC 27001 certificate, the latest annual report's cybersecurity section, or, for critical infrastructure operators (who also supply a sector registry listing), a sector security obligation. In-house teams prepare this for Cyber Verification Program Red Team Access, without guaranteed approval.